**We left our self-hosted Claude Managed Agents server on the default provider but pointed `ANTHROPIC_BASE_URL` at a gateway. Could that explain why an agent with a newer model won't save?**

It could. Under the default `inference.provider` value, `anthropic`, the server finds a model that's newer than its release in the provider's model list. A gateway named in `ANTHROPIC_BASE_URL` might not serve that list. The server then hasn't found the model, and saving the agent fails with `model is not supported`.

Check whether your gateway serves the model list. To use the model without the list, add a model entry to the server's settings, set the entry's `effort_default`, and restart your servers.